**Counting to 500 across a session's agents**

When several agents work in one Claude Managed Agents (beta) session, they do not get 500 apiece. One tally covers every agent in the session, counted once, and it may reach at most 500. The items being tallied are skills, the on-demand resources that supply workflows, context and best practices.